Thirty-seven tools, by one Claude marketplace listing's count, are meant to turn Claude into a full-service analyst for local search and AI visibility. That outcome is the listing's own claim. The work it says the tools span runs from Google Business Profile monitoring and AI search visibility tracking to campaign management, competitor intelligence and geo-grid rank tracking. All of this describes the Local Falcon plugin.